A developer maintaining a plain JavaScript service needs to show colleagues the fields of a record, yet the project has no type definitions to quote. The html-plan plugin's `doc-schema` block presents a data shape as text in its own language. Its `lang` attribute is required and takes `ts`, `sql`, `proto`, `json`, `py`, `graphql`, or whatever else the project states the shape in. For untyped code, the html-plan skill says to write a JSDoc typedef, or an object literal with a comment on each key, under `lang="js"`.

`title` gives the block a name. An `id` matters because it lets a reader's edits survive a page reload. A SQL project would write:

```html
<doc-schema id="table" lang="sql" title="scheduled_messages">
<script type="text/plain">
CREATE TABLE scheduled_messages (
  id       uuid PRIMARY KEY,
  send_at  timestamptz NOT NULL
);
</script>
</doc-schema>
```